**Q: What comes with the Google Merchant Center by Markifact plugin for Claude?**

It includes one connector and seven skills. The connector is named Markifact and connects to `api.markifact.com`. The skills each cover one kind of job:

- `getting-started` for onboarding and guidance on the plugin's workflow
- `google-merchant-center` for starting a task and picking the account
- `google-merchant-center-audit` for reviewing a whole account at once
- `google-merchant-center-disapprovals` for finding and fixing disapprovals
- `google-merchant-center-products` for adding, updating and removing products
- `google-merchant-center-promotions-shipping` for promotions, shipping and returns
- `google-merchant-center-reports` for performance reporting

The six skills whose names begin with `google-merchant-center` all carry out their Google Merchant Center work through Markifact.